**The Startup Lifecycle in Anthropic's "The founder's playbook"**

On May 14, 2026, Anthropic published "The founder's playbook: Building an AI-native startup." It is a practical playbook on how founders are using AI at every stage of the startup journey, and it supplies exercises, frameworks, and prompts for using Claude.

The playbook starts from Anthropic's claim that AI is reshaping how startups are built. In the article that introduced it, Anthropic described founders who had never written a line of code and who were nonetheless shipping production applications. Those founders, Anthropic said, were reaching revenue before scaling headcount and were building tools to automate their most tedious workflows. Anthropic drew a conclusion about the job itself: "The founder's role is shifting from individual contributor to orchestrator, allowing them to focus on the work only they can do."

To organize its guidance, the playbook takes the four core stages of the startup lifecycle and remaps them for what is possible in 2026. The stages are Idea, MVP (minimum viable product), Launch, and Scale. Each of the four is treated along the same lines. The playbook states the goals of the stage and its exit criteria, meaning the conditions for moving past it. It also names the common failure modes at that stage and gives the AI-powered exercises that work there.